# Questions and answers: how Anthropic's HR Plugin learns about your company

These answers concern the HR Plugin in Anthropic's `anthropics/knowledge-work-plugins` repository.

**Do I have to connect any systems first?**
No. Each command and skill works without integrations. You can provide offer details manually, describe your onboarding process, paste handbook content or upload a CSV of comp data.

**What do MCP connectors add?**
They link the plugin to your tools. An HRIS (the employee data system) and an ATS (the candidate pipeline system) auto-fill offers. An HRIS and a knowledge base provide onboarding templates. An HRIS also gives review history and live data for people reports, a knowledge base serves policy lookup, and a compensation data MCP serves comp analysis.

**How are policy questions answered?**
Ask naturally, for example "What's our parental leave policy?" The `employee-handbook` skill, which covers company policies, benefits and procedures, triggers on its own and searches your connected knowledge base.

**Where do standing company details go?**
They go in `settings.local.json`. Claude Code users save it at `human-resources/.claude/settings.local.json`. Cowork users may save it in any folder shared with Cowork through the folder picker, and the plugin finds it automatically.

**Which fields does the template contain?**
At the top level are `company`, `headquarters` and `employeeCount`. A `benefits` object holds `healthInsurance`, `pto` and `parentalLeave`. A `compensation` object holds `currency`, `equityType` and `vestingSchedule`.

**What happens if I never create the file?**
The plugin asks you for the information interactively.